Multiplying 28,600 MTok (million tokens) of input by $5.00 gives $143,000, and multiplying 1,500 MTok of output by $25.00 gives $37,500. Together they make $180,500 USD a month, Anthropic's estimate for moderating 1 billion 100-character posts at those rates, with the caveat that real costs might not match. Choosing between the two models that carry these rates changes nothing in the calculation: they are Claude Opus 4.8 and Claude Opus 5.